**List Workspaces returns everything, right? I'm feeding its IDs into the Claude rate limits endpoint.**

Not quite everything. List Workspaces includes the default workspace only when you pass `include_default=true`, so a call without it leaves that workspace out of your list.

Apart from that, List Workspaces is the right programmatic way to get the `workspace_id` that the Rate Limits API needs in `/v1/organizations/workspaces/{workspace_id}/rate_limits`. For a one-off lookup, the Workspaces page in the Claude Console at `platform.claude.com/settings/workspaces` shows the IDs too. A workspace ID looks like `wrkspc_01JwQvzr7rXLA5AGx3HKfFUJ`. The rate limit calls themselves are part of the Admin API and need Admin API credentials; keys scoped to a single workspace don't work.